A price-comparison bot includes a sanity check that raises an alert whenever a streamed piece of Claude's response opens and closes with no updates in between. The alert fires every time web search results come back, although nothing is broken.

In a Claude Messages API stream, a content block has any number of `content_block_delta` events between `content_block_start` and `content_block_stop`, and zero is a valid number. These blocks arrive whole, without deltas:

- Server tool results, such as `web_search_tool_result`.
- `redacted_thinking` blocks, unless the request asks for token estimates.
- The `fallback` block at each model boundary of a server-side fallback.

The bot should remove the alert for these block types and keep each such block as it arrives. Code that creates a block only on its first delta would lose them altogether.